A Claude connector, the link between Claude and an outside app or service, inherits each person's permissions from that service. If a user can't open a particular file, channel or record in the source system, the connector can't reach it from Claude either. One exception applies to custom connectors that use a shared credential. Such a connector reaches whatever the shared credential can access, so its reach is set by the credential instead of by the individual user's own permissions.